**Eleven tools for macOS desktop interaction**

Eleven named tools make up the set that one Claude marketplace plugin offers to agents working on a Mac desktop. Click, Type, Scroll, Move and Shortcut are among them, along with App, Shell, Snapshot, Wait, Scrape and Notification. The plugin is MacOS-MCP, an open-source MCP server that connects AI agents with macOS.